**Five terms on the Claude Opus 4.6 specification sheet**

*Input and output modality.* This entry records what a model accepts and what it sends back. Claude Opus 4.6, addressed on the Claude API as `claude-opus-4-6`, reads text and images and writes text. A request can include a photograph or a chart, but the reply is always text.

*Active (legacy).* A status has two parts here. "Active" says that Claude Opus 4.6 still serves requests, and "legacy" says that it is no longer the current Opus model. The model was released on February 5, 2026. Its retirement date is stated as a lower bound: not sooner than February 5, 2027.

*Training data cutoff.* The data used to train Claude Opus 4.6 runs to August 2025.

*Reliable knowledge cutoff.* This is a separate and earlier date, the point through which a model's knowledge is most extensive and dependable. For Claude Opus 4.6 it is May 2025, three months before the training data ends. The current models reach further. Claude Fable 5.2 and Claude Haiku 5.5 have a reliable cutoff of June 2026, and Claude Opus 5.6 and Claude Sonnet 5.6 have one of October 2026.

*Adaptive (extended deprecated).* Two thinking modes appear in this label. Adaptive thinking leaves the amount of thinking to the model, and the developer steers it with the effort parameter. On the Claude API, Claude Opus 4.6 uses `high` effort when none is set. Extended thinking is the manual mode from earlier models, controlled with `budget_tokens`. On Claude Opus 4.6 that manual mode is deprecated, so new work should use adaptive thinking.